# How to keep Claude Code Remote Control running on a machine you reach over SSH

This procedure hosts Claude Code sessions on a remote dev box and leaves them reachable from claude.ai/code or the Claude mobile app after you log out of SSH. Remote Control needs a Pro, Max, Ultra, Team, or Enterprise plan (with the Owner's toggle enabled on Team and Enterprise) and does not support API keys.

**1. Open `tmux` or `screen` first.** The web and mobile interfaces are only a window into the `claude` process. If that process stops, for example because its terminal closes, the session is offline until you bring it back. Starting it inside `tmux` or `screen` keeps it alive when SSH disconnects.

**2. Start server mode if you want more than one session.** An ordinary Claude Code instance carries a single remote session at a time, whereas server mode runs multiple concurrent sessions from one process.

```bash
tmux
# then, inside tmux:
claude remote-control
```

**3. Know how to revive a crashed session.** With Claude Code v2.1.238 or later, send the crashed session a message from any connected device, and Claude Code serves it again.

**4. Check your startup flags before relying on step 3.** A server launched with `--spawn=session`, `--continue`, or `--session-id` exits when its session crashes. A message from your phone won't help in that case, so log back in to the machine and restart the server.

The same dependence on a live process applies on a desktop computer: quitting the Desktop app or VS Code that runs the session takes it offline too.